**Q: Our pattern-matching filter is fast but clueless about meaning, and our human reviewers get the meaning but are slow. Do I have to pick one?**

No. Content moderation with Claude addresses both needs, because Claude pairs semantic understanding (grasping what a message actually means) with the ability to return moderation decisions quickly. The weakness you're seeing in your filter is common to traditional ML approaches: simple pattern matching and bag-of-words models often struggle to capture a post's tone, intent and context. Human moderators have the opposite profile. They excel at understanding meaning, but content has to wait until they've had time to review it. Wanting both qualities at once is a key sign that an LLM such as Claude suits your application.